**Unlabeled and mislabeled content in Claude**

A Microsoft 365 file or email that has no label, or has the wrong one, may not be blocked from Claude even after an organization has chosen Microsoft Purview sensitivity labels to block. The check goes by whatever labels Microsoft and the document report. Anthropic presents sensitivity label blocking, the public beta it announced for Claude Enterprise plans on November 18, 2026, as an addition to an organization's own data protection controls and not a substitute for them.